"Packaging contradictions" is the fourth and final item in the Zoom plugin's "Unreal Common Issues" guide in Anthropic's knowledge-work-plugins repository. It covers the case where changelog or reference links for the Zoom Meeting SDK for Unreal look inconsistent. In that situation the guide says to "trust runtime behavior + validated wrapper docs + controlled test matrix", naming three kinds of evidence to rely on together.